**Q: I want to list AI Fluency for Scientists on my CV. I assume I get a badge when I finish, and how long will it take me?**

There is no badge to list: the Claude Academy course AI Fluency for Scientists (beta) offers no completion badge. As for length, the course contains 40 lessons and takes about 3 hours in total. What you take away from it is the set of things you build along the way, such as a workspace where Claude already knows your research and a five-task benchmark for checking whether a new model is better at your work.